Dmitri, an open-source maintainer, lets Claude Code work with his GitHub repository through an MCP server. Browsing issues can proceed as usual, but he wants a question raised whenever a call might change the repository.

A Claude Code mod can handle `tool.check`, the event where Claude Code decides whether a tool call may run. This JavaScript hook matches tool names starting with `mcp__github__` and returns an `ask` decision for each call that isn't read-only and wasn't already denied:

```javascript
on('tool.check', { tool: /^mcp__github__/ }, async ($, e, next) => {
  const decided = await next(e)
  if (e.isReadOnly || decided.decision === 'deny') return decided
  return { decision: 'ask', reason: 'This tool can change the GitHub repository' }
})
```

Read-only and denied calls keep Claude Code's own decision from `next(e)`. `e.isReadOnly` requires Claude Code v2.1.304 or later, and for an MCP tool it is `true` when the server sets `readOnlyHint` to `true`.